**`"truncated": true` on tool blocks cut by a size cap**

`"truncated": true` is set on a tool block when the Compliance API local session messages endpoint (Claude Enterprise) cuts a string at a byte cap, either `tool_use_input_max_bytes` or `tool_result_max_bytes`. The cut falls on a character boundary, and a suffix is appended inside the string itself, for example:

```
…[truncated; pass tool_result_max_bytes=-1 for the server max]
```

A `tool_use` block's `input` is a JSON-encoded string, and once truncated it is not valid JSON. Parse inputs only from untruncated blocks, or raise the cap and refetch.